Before a sales and marketing team adds an advertising tool to Claude, their operations lead wants to know two things: whether anyone has confirmed who built it, and how the marketplace classifies it.

For the Ads by Markifact plugin, the Claude marketplace page answers both. Its developer tier is Verified. The marketplace explains the label this way: "Verified plugins come from developers whose identity Anthropic has verified." The developer in this case is Markifact, and what the label says was verified is the developer's identity. As for classification, Ads by Markifact is listed in two categories, Marketing and APIs. The operations lead can record the plugin as made by Markifact, Verified tier, filed under Marketing and APIs.